A mobile developer named Rafael joined a project where Claude Code sessions start as a reviewer agent. Today he wants a different agent for a single session, and he is about to edit the settings file and change it back afterward.

The behavior comes from the Claude Code `agent` setting, which runs the session as a named subagent with that agent's system prompt, tool restrictions and model. Its value is a string naming a built-in or custom agent:

```json
{
  "agent": "code-reviewer"
}
```

The key is unset by default and can live in any settings file: user (`~/.claude/settings.json`), project (`.claude/settings.json`), local (`.claude/settings.local.json`) or managed. Rafael doesn't have to touch any of them. Starting Claude Code with the `--agent` flag takes precedence over the setting for one session, so the file can stay as it is.